**Q: We use Claude through Google Cloud, the Anthropic-managed option. What address do I POST to if I want to change an existing Managed Agents session?**

The Update Session endpoint on Google Cloud (Anthropic managed) is:

```
https://claude.googleapis.com/v1/projects/$ANTHROPIC_GOOGLE_CLOUD_PROJECT/locations/global/workspaces/$ANTHROPIC_GOOGLE_CLOUD_WORKSPACE_ID/invoke/v1/sessions/$SESSION_ID
```

Three values are yours to fill in: the project (`$ANTHROPIC_GOOGLE_CLOUD_PROJECT`), the workspace ID (`$ANTHROPIC_GOOGLE_CLOUD_WORKSPACE_ID`) and the ID of the session (`$SESSION_ID`). The host is `claude.googleapis.com`, and the location segment is `global`. Note that `v1` appears twice, once directly after the host and once after `/invoke`.

Update Session is a beta operation, so Anthropic's example call sends `anthropic-beta: managed-agents-2026-04-01`. It authenticates with a Bearer token from `gcloud auth application-default print-access-token`.